A study-notes app has an agent browse to long tutorials and summarize them. The current approach takes a screenshot, scrolls, and takes another, a dozen times per article, just to collect the words.

When the browser is already on a text-heavy page, the `get_page_text` member of the browser use tool on Claude Platform (`browser_toolset_20260801`) does this more directly. It returns the page's visible text as plain text and gives priority to the main article content, which suits articles, documentation, and similar pages. Its only input is an optional `tab_id`; without it, the active tab is read.

The app's executor, the code that runs Claude's calls against its own browser, extracts the text and sends it back in a `text` block. For buttons and fields that Claude needs to act on, `read_page` is the member that returns the accessibility tree with element references.